A logician auditing a finished run finds a late follow-up question in the folder with no result beside it. She wants to know whether the run skipped something by mistake.

In `/math-proof:siege`, from the math-proof plugin for Claude Code, this can be by design. When the judge sub-agent says it wrote extra query files, Claude confirms that they exist and runs them as a wave of parallel workers. Answers land in `DIR/extra_q{k}.answer.md`, where `DIR` is the run directory. The same judge step is then relaunched once, with this added first paragraph:

"Your extra queries have been answered: read DIR/extra_q*.answer.md (the index says which exist). Finish the step now; do not write further extra queries in this step."

If the relaunched step writes a second batch of extra files anyway, that batch is left on disk unanswered.